**Choosing between two Claude Academy courses on AI fluency**

Claude Academy offers AI Capabilities and Limitations and AI Fluency Framework & Foundations. They approach AI use from different sides.

| Your situation | Course that fits |
|---|---|
| You want to understand the machine: the properties of AI and how its characteristic failures arise | AI Capabilities and Limitations |
| You want depth on the human competencies of working with AI | AI Fluency Framework & Foundations |
| You finished AI Capabilities and Limitations and have not taken the other course | AI Fluency Framework & Foundations, the natural next step |

**Take AI Capabilities and Limitations for machine-side context.** It suits someone who gets a bad output and cannot tell what sort of problem it is. The course holds that fluency does not come from learning every failure mode by heart. It builds a compact, clear mental model of the machine, so that a user can identify the kind of error in front of them and answer it appropriately.

**Take AI Fluency Framework & Foundations for the human side.** It goes deep on the competencies for which the other course supplies the machine-side context.

**How the two fit together.** Claude Academy presents the Capabilities and Limitations framework and the 4D Framework as two halves of one system. The 4D Framework concerns human competencies, called the 4Ds. The Capabilities and Limitations framework describes four properties of AI, and those properties explain what the 4D competencies are responding to. Picking one course first is therefore a matter of which half you need now.